To list clinical notes through the Zoom Healthcare API, an integration sends a GET request to the path `/clinical_notes/notes`, which has no `{noteId}` segment. In the endpoint table of `healthcare.md`, the reference shipped with the partner-built Zoom plugin for Claude in Anthropic's knowledge-work-plugins repository, this is the only operation on that path. Its operation ID is `GetClinicalNote`.